Before writing any code, the lead developer of a plant-identification app has to pick an interface for tracking how much Claude the app consumes and what it costs. A search turns up two candidates on Claude Platform with similar names.

The one to build on is the Usage and Cost Analytics API. It is in beta, and it slices usage and cost by more grouping and filtering dimensions than the older option. The older option, the Usage and Cost API (`/v1/organizations/usage_report/messages` and `/v1/organizations/cost_report`), is legacy, though still supported for Claude Console organizations.

Suppose a colleague had already wired the plant app to those two legacy paths. That work would not be a dead end, because an existing integration can be migrated from the Usage and Cost API to the Usage and Cost Analytics API.